Inheriting a five-year-old real-estate chat service, Tomás finds several middleware layers that touch each request. He can't tell by reading whether any of them rewrites older turns, and a move to Claude Fable 5.2 is planned.

A test exists for this. The Claude Fable 5.2 and Claude Mythos 5.2 migration guide has one in its prefix check section, meant for code that builds the `messages` array itself.

The prefix check tests whether anything before a thinking block, including `system`, `tools` and earlier messages, has changed since the model produced it. On Claude Fable 5.2 a failed check returns a 400 error saying `The block is bound to a different conversation`. Tomás's code is safe if it keeps `system` and `tools` constant, only appends to `messages`, and sends each assistant turn back exactly as returned, with every block in order.